**First-byte deadline: default wait**

The first-byte deadline is a Claude Code timer that aborts a request when no response headers arrive after Claude Code sends it. For the first attempt, the default wait is 180 seconds on the direct Anthropic API. On Claude Platform on AWS, or on Amazon Bedrock where the timer is opt-in through `CLAUDE_ENABLE_BYTE_WATCHDOG_BEDROCK=1`, it is 300 seconds. Claude Code adds one second per 32KB of request body to those figures, so larger requests get more time.